The **Only selected roles** value of **Inspect** has a side effect on memberless traffic in Claude Enterprise Inference hooks. It limits AI security server checks to members who are set to **Custom roles** and hold a selected role, and any request with no member behind it goes uninspected. Requests made with API keys fall in that group, and so do Claude Tag conversations in Slack.